On the Claude Console's Rate limits page (platform.claude.com/spending/rate-limits), **Request tier increase** handles two kinds of request for a Claude API organization: higher rate limits and a higher monthly spend cap. It isn't the only route. Anthropic support, at support.claude.com, can raise limits as well and is the place to go when the need is urgent. Claude Platform on AWS labels its button differently, as **Request higher limits**.